**When does the Admin API let me delete the record of an EFS bucket immediately, and when does it say no?**

The bucket's status decides much of it. In Enterprise Frontier Safeguards (EFS, in beta), Anthropic's record of a customer-owned Amazon S3 bucket is called an External Storage. If the status is `pending_configuration` or `available`, Anthropic deletes the External Storage at once. If the status is `active`, Anthropic refuses the delete. A `draining` bucket follows a longer path that starts with a 400 error.

Your organization's policy can block the delete as well. While that policy lists the bucket, Anthropic refuses the request, so remove the bucket from the policy before you send it.